A student working down a tiered math worksheet made with Anthropic's `k12-lesson-differentiation` skill meets the parts in a set sequence. First comes a title giving the group (A, B or C) and the lesson, with name and date blanks beneath it. Vocabulary and sentence supports appear before any problem. After the problems come tier-only add-ons, if the tier has any, then an "If you finish early" task and a final "Reflect" question. This sequence is the worksheet outline in the skill's math reference file.